A coding agent that pauses for your go-ahead before every agent toolset call can be built with one Python SDK request to Claude Managed Agents (beta):

```python
agent = client.beta.agents.create(
    name="Coding Assistant",
    model="claude-opus-5-6",
    tools=[
        {
            "type": "agent_toolset_20260401",
            "default_config": {
                "permission_policy": {"type": "always_ask"},
            },
        },
    ],
)
```

The request names the agent, selects `claude-opus-5-6`, and enables the agent toolset. The pausing comes from the permission policy, which `default_config` applies to all tools in the toolset, and whose type here is `always_ask`.